**Can something outside my terminal, like a failing build, get Claude Code's attention on its own?**

Yes, that is what channels are for. A Claude Code channel is an MCP (Model Context Protocol) server that pushes events into a running Claude Code session. The events can be webhooks, alerts or chat messages, and once they arrive Claude can react to them even though they started somewhere other than the terminal. A failed build reported by your CI system is a typical case.

Check availability before you start. Channels are in research preview. If you belong to a Team or Enterprise organization, the organization has to enable channels explicitly before you can use them.